Two colleagues at a travel-booking startup disagree. The developer wants Claude to ship changes without waiting for anyone, while the release manager wants her say over whatever reaches customers. Anthropic's AI-native SDLC playbook gives each of them a place by tiering the agent's autonomy by environment in its CI/CD play.

In development, the agent deploys freely. In production, the agent prepares the release, the release manager authorizes it, and a hook enforces the production gate. A hook is a script that runs before Claude acts and can allow, ask or block. Staging, the playbook says, "sits somewhere in the middle." The tiers follow the play's governing principle that the agent may act up to the production gate and cannot pass it, with per-environment permission tiers setting how much it may do on the way there.